**Questions an Azure administrator asks about Anthropic's access to a Claude CMEK key**

Customer-managed encryption keys (CMEK) let Claude Platform or Claude Enterprise use a key that you create in your own Azure Key Vault. These answers describe the access involved.

*Which identity uses the key?*
Anthropic's multitenant application, named `anthropic-cmek-client-us`, with client ID `8635ae1a-3e5d-44e8-a4ed-e0f614466f87`. Use that name and ID only. Never use ones that arrive by email or chat.

*Does the application ask for Microsoft Graph permissions?*
No, it requests none.

*What can it do with the key?*
The role you assign, **Key Vault Crypto Service Encryption User**, lets it read the key's metadata and use the key to wrap and unwrap other keys.

*Where is that role assigned?*
On the key. In the Azure portal, open the key itself rather than the vault, select its **Access control (IAM)** tab, and click **Add > Add role assignment**. Pick the role and choose `anthropic-cmek-client-us` as the member.

*Can the vault be reached through a private endpoint?*
No. Private endpoints aren't supported, so `publicNetworkAccess` has to be `"Enabled"`.

*Must the vault then accept traffic from every address?*
It doesn't have to. `networkAcls.defaultAction` may be `"Allow"`, or it may be `"Deny"` provided that Anthropic's outbound IP addresses are listed in `ipRules`. With `"Deny"`, your own `az keyvault key` commands need to run from an address the vault allows.

*How are Anthropic's key operations recorded?*
Through a diagnostic setting on the vault for the `AuditEvent` log category. That setting is a prerequisite, and a vault that lacks it keeps no audit trail of Anthropic's key operations.